To show the current model or an estimated session cost above the message box in Claude Desktop on 3P, a status program reads a single line of JSON from standard input, for example `{"session_id": "…", "model": {"id": "…", "display_name": "…"}, "cost": {"total_cost_usd": 1.24}}`. Empty fields are omitted, so an absent `cost` should be treated as "no estimate" and never as 0. The USD figure is a display-only estimate that depends on `inferenceModelPricingEnabled` being on. None of these values should be used to construct file paths. This input goes to the program configured in `sessionStatusLine` (since 4.4212.0).